**`httpx2` imports or `httpx2.alias_httpx()`: the two migration routes**

`httpx2` replaces `httpx` as the HTTP layer of the `anthropic` Python SDK 1.x, and a Claude API project can adapt in either of two ways. The first edits imports so that each `httpx` object passed to or received from the SDK comes from `httpx2`, custom transports, auth flows and event hooks included. The second calls `httpx2.alias_httpx()` at the top of an application entry point. Which one to take is the project owner's decision.

```python
import httpx2

httpx2.alias_httpx()
```